**Egress policy in the tunnel Helm chart: effect on new servers**

The egress policy of the Helm chart for Claude Enterprise MCP tunnels adds a requirement when it is on: a newly routed MCP server must also be listed in `networkPolicy.egress.mcpServers`, which is a top-level chart value. A default rule allows all pods in the release's namespace, and the first entry in the list ends that rule. When starting from an empty list, enter your other MCP servers along with the new one.